**Q: Doesn't the diff mod in Claude Code run `--shortstat` up front on every fetch, same as the built-in panel?**

It doesn't. The built-in panel runs `--shortstat` first, or in the same git after a short listing of that comparison base. The diff mod's `/diff` pane normally takes its totals from the rows of `git diff --numstat`, and it runs `--shortstat` only after a listing that was too long for the host to return whole.

Once that has happened for a base, the order changes for it. Later fetches of that base run `--shortstat` first, and they list files only when it counts 500 changed files or fewer.